**Suffixes after `office_agents/`**

`office_agents/` begins seven `product_surface` values on Compliance API local sessions (Claude Enterprise, on users' machines). The suffixes `excel`, `powerpoint`, `word`, and `outlook` identify Claude for Microsoft 365. The suffixes `google_docs`, `google_sheets`, and `google_slides` identify the Claude add-ins for Google Docs, Google Sheets, and Google Slides. With no suffix, `office_agents` means the app was not recorded. Nothing else in the response reveals it, so do not assume Microsoft 365.